`/one-pager`, a command in the Investment Banking plugin of Anthropic's anthropics/financial-services repository, includes a visual review step that follows creation of the company strip profile slide. Claude is told to convert the slide to an image, check it for text overlap or cutoff, verify that all data is populated with no placeholders, and show the preview to the user for approval.